# Decision guide: three Claude Code variables that outrank a setting

Some Claude Code behaviors can be configured both by a setting and by an environment variable. In the three cases below the variable takes precedence, so reach for it when you need to overrule what is configured, and check for it when a setting seems to do nothing.

**Which claude.ai Project is my usage reported under?** The `/project` command, the `attributionProject` setting and your organization's default can each name one. `CLAUDE_CODE_ATTRIBUTION_PROJECT` overrides all three. Give it the Project's UUID or ID and set it in the launch environment. It is sent under the same conditions as the `attributionProject` setting, and it requires Claude Code v2.1.305 or later.

**Should Claude Code connect to my IDE?** Launched inside a supported IDE's integrated terminal, it connects automatically. `CLAUDE_CODE_AUTO_CONNECT_IDE` outranks the `autoConnectIde` global config setting:

- Choose `false` to prevent the automatic connection.
- Choose `true` when auto-detection fails, as when tmux obscures the parent terminal, to force an attempt.

**Do I want a diff of what a Bash command changed?** Claude Code can record a diff of the files that changed while a Bash command ran. `CLAUDE_CODE_BASH_EDIT_DIFF` takes precedence over the `bashEditDiffEnabled` setting and needs v2.1.269 or later:

- Choose `0` to turn the diff off.
- Choose `1` to record it in every permission mode.

A variable set in the shell lasts for that terminal session, which suits a temporary override. To see whether one is set on macOS, Linux or WSL, print it in the same shell:

```bash
echo $CLAUDE_CODE_BASH_EDIT_DIFF
```